An online marketplace lets Claude publish classified ads via a tool. Its developer wants a quiet stop, with nothing published and no exception raised, whenever Claude declines a request.

In a streaming beta tool runner from the TypeScript SDK, two situations call for a plain `break` out of the runner loop, before any tool executes. The first is `stop_reason === "refusal"`: a refusal can interrupt a `tool_use` block (Claude's tool call) partway through its input, so that turn's tools must never run. The second is less obvious. A message ending in `end_turn` may still contain a `tool_use` block, and after a fallback that block can be the call made by the model that refused.

```typescript
for await (const messageStream of runner) {
  const message = await messageStream.finalMessage();
  const hasToolUse = message.content.some((b) => b.type === "tool_use");
  if (message.stop_reason === "refusal") break;
  if (hasToolUse && message.stop_reason === "end_turn") break;
  // further stop_reason checks
}
```